Starting a new presentation, opening one, saving it, closing it and exporting a PDF are tasks that apply to a whole presentation rather than a single slide. When Claude works in Microsoft PowerPoint on macOS, the tools named for these tasks are, in the same order, `create_presentation`, `open_presentation`, `save_presentation`, `close_presentation` and `export_pdf`. All five come from the PowerPoint (By Anthropic) extension in the Claude marketplace.